When a furniture manufacturer gave notice on its product-description writer, the vendor's engineer found no checklist for the special handling of its Claude traffic. For months, the manufacturer's safety data had been going to the vendor's bucket.

That handling is Enterprise Frontier Safeguards (EFS), in beta for customer traffic on select models. The "End EFS for a customer" procedure covers three actions: moving the customer's traffic, removing the eligibility mark, or deleting the customer's user profile.

Each action touches a piece of the original setup. Traffic matters because EFS applies to every request in a workspace that has it on. The mark is what the vendor placed on the manufacturer's user profile after checking eligibility, before Anthropic approved it. The user profile is the API record whose ID travels with each request and lets Anthropic tell this customer's requests apart from the vendor's and other customers'.